**Timeline of a Zoom Windows Meeting SDK Session, from Authentication to Shutdown**

The stages below trace the sample code in the Zoom plugin for Claude, found in anthropics/knowledge-work-plugins.

**Stage 1: waiting for authentication.** With the JWT submitted, the app can wait in `WaitForAuthenticationWithProgress(int timeoutSeconds = 30)`. Until authentication completes or an exit is requested, every pass pumps Windows messages with `PeekMessage(&msg, NULL, 0, 0, PM_REMOVE)`, `TranslateMessage` and `DispatchMessage`, then sleeps 100 ms. A "Still waiting..." line appears at 5-second intervals, and the function gives up with false at the timeout, 30 seconds by default.

**Stage 2: requesting the join.** Four actions follow in order: `CreateMeetingService(&g_meetingService)` builds the `IMeetingService` declared in `meeting_service_interface.h`, `SetEvent` attaches an `IMeetingServiceEvent` listener, the app fills a `JoinParam`, and it calls `Join(joinParam)`. Both `CreateMeetingService` and `Join` have their results tested against `SDKERR_SUCCESS`.

**Stage 3: the gap after `Join()`.** A successful return still leaves the app outside the meeting. Entry is confirmed when `onMeetingStatusChanged(MeetingStatus status, int iResult)` reports `MEETING_STATUS_INMEETING`.

**Stage 4: in the meeting.** Only now should the app ask the meeting service for controllers, such as `GetMeetingAudioController()`, `GetMeetingVideoController()` and `GetMeetingChatController()`. The sample invokes its `SetupControllers()` function from the `MEETING_STATUS_INMEETING` case for this reason.

**Stage 5: shutdown.** `Cleanup()` calls `DestroyAuthService(g_authService)` when the auth service exists, resets that pointer to `nullptr`, and finishes with `CleanUPSDK()`. The sample reaches this stage at a successful exit, or early if `AuthenticateSDK` or `WaitForAuthentication` fails.